A price counter in the quote-build skill of the Claude for Manufacturing plugin re-derives from the operation record and never reopens CAD. The operation record is the data kept with the quote for each operation, including its setup and run figures, the quantity breaks they were priced at, the sources cited and the geometry estimate's `document_ref` and approval state.